Rosa edits wedding videos on a MacBook, and this morning a warning told her the startup disk was almost full. She doesn't know which files are taking the room, and she would rather ask for help in Portuguese than in English.

Mac Disk Cleaner, a plugin listed in the Claude marketplace, is meant for this problem. Its listing says it frees up disk space on a Mac in three ways: it clears caches, it finds large files, and it gives smart storage recommendations. Finding large files answers Rosa's question about where the space went. The listing also states that the plugin "Works in any language," which covers her Portuguese.

To get it, Rosa opens claude.com/marketplace/plugins/mac-disk-cleaner and selects Add to Claude, a link that opens in a new tab.